On Friday afternoon, backend developer Owen has a red error in his editor, a failing test and a branch with merge conflicts. He would rather not copy each problem into a chat by hand.

The VS Code extension in Claude Code 2.1.331 added two commands that help. "Fix with Claude Code" appears as a quick fix for errors and warnings, and on failed tests in the test peek and the Test Results view. Choosing it puts the problem into the chat box.

For the branch, there is "Resolve Merge Conflicts". Owen finds it in two places: the editor title of a file with merge conflicts, and the Merge Changes group in Source Control.